**Q: I'm new to this. Claude Code seems to come with something that looks things up in the Claude API documentation, and I believe I can switch it off if I don't want it. Do I have that correct?**

Yes. What you are describing is Claude Platform, a built-in plugin that Claude Code 2.1.349 added. It searches the Claude API docs as you build. The release made it available on the Pro, Max and Ultra plans, in interactive terminal sessions. To turn it off, open the plugin command inside a Claude Code session and disable Claude Platform there:

```
/plugin
```